Organization-wide access is the only level at which the Claude Admin API manages Workload Identity Federation service accounts, issuers and rules. These endpoints disregard any workspace binding, so a token accepted there reaches the whole organization. The credential they expect is an OAuth bearer token with the `org:admin` scope. A user or a service account qualifies for that scope only by having the admin role, and Anthropic grants it to no one else.